A museum's membership coordinator has three pictures in mind: where members live by region, how visitors move from a first ticket to a renewal, and which partner institutions are linked to which.

Each has its own row in the chart guide of the data-visualization skill, which ships in the Data Analyst plugin in Anthropic's knowledge-work-plugins repository. Members by region is a geographic pattern, and the best chart is a choropleth map, with a bubble map or hex map as alternatives. The visitor journey is a flow or process, for which the skill recommends a Sankey diagram; a funnel chart is the alternative when the stages are sequential. The partnerships form a relationship network, best shown as a network graph, and the skill names a chord diagram as the other choice.